The `/plugin-dev:create-plugin` command, part of Anthropic's plugin-dev toolkit for building Claude Code plugins, asks clarifying questions at each phase of its workflow and loads the relevant skills automatically. It uses agent-creator for AI-assisted agent generation and runs validation utilities, among them `validate-agent.sh` and `validate-hook-schema.sh`. It also guides the developer through testing and verification, and it follows plugin-dev's own patterns.